`CLAUDE.md` files, the markdown instruction files that Claude Code reads automatically, can exist in several places. Claude Code merges what it finds, going from broad to specific:

- `~/.claude/CLAUDE.md` covers every project on your machine.
- `<repo-root>/CLAUDE.md` covers the current project.
- `<subdir>/CLAUDE.md` covers that one subdirectory and loads on demand, when Claude reads files there.

The result is a combined set of instructions drawn from each level that has a file.